Connecting to mcp.chatamatic.io is the role of one component in a two-component plugin on the Claude marketplace, and that component is called Chatamatic. Alongside it sits a second component, comment-to-dm, which deals with campaigns that answer a keyword with a direct message (DM). These two are what the marketplace listing gives as the contents of the Chatamatic plugin for Claude.